A freelance consultant is writing an inventory of the tools that a client's social scheduler gives Claude. She has already recorded those for drafts, queue, media, tags and comments, and needs the exact names of whatever is left.

The client uses Typefully, whose listing on Claude's marketplace shows 24 tools. Eight fall outside her finished groups. Four carry engagement in the name: `create_engagement`, `list_engagements`, `get_engagement_parent` and `engagements_detach_engagement`. Two refer to social sets: `list_social_sets` and `get_social_set_details`. The remaining pair are `get_me` and `linkedin_resolve_linkedin_organization_from_url`, the latter being the only tool named for a single platform. LinkedIn is one of six networks Typefully schedules for, alongside X (Twitter), Substack, Threads, Bluesky, and Mastodon. She copies the eight identifiers into her inventory exactly as written.